**Q: I'm writing my first Agent Skill. Can the main file just be a list of steps for the agent?**

Steps alone are not enough. The `SKILL.md` file of an Agent Skill has two parts. One is metadata, which must include at least `name` and `description`. The other is the instructions, which tell the agent how to perform a specific task, and that is where your list of steps belongs. The metadata has a practical job: at startup an agent loads only the name and description of each skill, and it reads the full instructions when a task matches the description. So fill in both fields along with your steps.